**Getting a Claude Desktop policy applied alongside Claude Code managed settings**

When Claude Code managed settings replace the Claude Desktop policy on a computer, the change belongs wherever those settings originate. For server-managed settings, a registry policy, a configuration profile, or a `managed-settings.json` file, Claude Code has to be told to merge Claude Desktop's values. Only the highest-priority one that the session uses is consulted for this instruction, so every one that holds the Claude Code policy should carry it. In `managed-settings.json`, the instruction is this key and value:

```json
{ "parentSettingsBehavior": "merge" }
```

Output from a `policyHelper` is never merged and needs a different fix.